Per minute, per hour or per day: those are the three fixed intervals over which Claude Platform's legacy Usage and Cost API aggregates usage data for a Claude Console organization. Each interval is called a time bucket, and the values are written `1m`, `1h` and `1d`. A caller of `/v1/organizations/usage_report/messages` picks one through the `bucket_width` query parameter:

```text
bucket_width=1d
```

Teams starting a new integration should look to the beta Usage and Cost Analytics API rather than this legacy one.